A second-year chemistry student pays for Claude Pro at home and has just received a second Claude login through her university. She assumes that the two accounts are the same kind of product and plans to treat them identically.

They belong to different categories. The university login is a Claude for Education account, which is associated with her university's Claude for Education partnership. Claude for Education is one of Anthropic's commercial products, in the same group as Claude for Work and the Anthropic API. Claude Free, Pro and Max are consumer products, so her personal Pro subscription sits in the other group. When she looks up who manages the data in her campus account, she should read the information for Claude for Education and not the information for the consumer plans.